Remote Control for Claude Code is not affected by the retirement of Dispatch. Dispatch was a limited beta feature of Claude Cowork that let people message Claude from a phone and have it work on their computer. Its shutdown ends Dispatch messaging, new phone pairing with Dispatch, and Dispatch notifications, and it changes nothing about Remote Control for Claude Code.